**Safety and Other Assessments in the Clinical-Trial-Protocol Skill**

Anthropic's healthcare plugin, kept in the GitHub repository anthropics/healthcare, contains a clinical-trial-protocol skill that drafts preliminary study protocols for drugs and medical devices. Its Step 4 subskill, "Clinical Protocol Operations and Statistics," instructs Claude to write protocol Section 8.2, Safety and Other Assessments, at about 200 lines. Eight topics make up that part of the protocol: laboratory tests, imaging, physical examinations, vital signs, electrocardiogram (ECG), cardiac assessments, disease-specific assessments and quality control. ECG and cardiac assessments appear only if the study requires them.

The laboratory specification begins with a complete blood count with differential, run on an automated hematology analyzer, for which fasting is not required. A comprehensive metabolic panel follows, with creatinine clearance calculated by the Cockcroft-Gault equation. Coagulation tests (PT/INR, aPTT) and urinalysis are added if relevant, and reference ranges are the local lab's normal ranges.

Imaging is assessed against RECIST v1.1, modified RECIST or WHO criteria, and images are stored in PACS in DICOM format. Physical examinations come in two kinds: a complete examination of all body systems at baseline and the final visit, and a directed examination at interim visits that focuses on intervention-related findings.

Where ECG monitoring is required, the protocol calls for a 12-lead ECG, names its QTc (corrected QT interval) formula, Fridericia or Bazett, and defines a threshold for QTc prolongation. The skill's example threshold is QTc >480 ms or an increase >60 ms from baseline. Where cardiac assessments are required, an echocardiogram or MUGA scan measures left ventricular ejection fraction (LVEF), and the protocol defines the LVEF decline that leads to dose modification or discontinuation.

The skill's own disclaimer states that its output is a preliminary protocol and does not constitute FDA or IRB determination or approval.